One typo in an address sent a fashion label's Claude invitation to the wrong mailbox. The developer of the label's intern portal now wants an undo button beside every invitation that is still waiting for an answer.

Invites in the Claude Enterprise (claude.ai) Admin API cover the whole flow. The portal creates one with `POST /v1/organizations/invites`, which sends the invitation email. To show where things stand, it reads all invites with `GET /v1/organizations/invites` or a single one with `GET /v1/organizations/invites/{invite_id}`. The undo button calls `DELETE /v1/organizations/invites/{invite_id}`, which withdraws an invitation before it is accepted.

Tracking status needs an Enterprise Admin API key with `read:members`, while sending and withdrawing need `write:members`. An invite can carry only the `user` or `managed` role, and `managed` additionally requires `write:rbac_groups`.